A test suite that stops asserting as soon as a summary arrives has not shown that Claude's thinking in the retained turns is still valid. On models with preserved thinking, like Claude Fable 5.1, that verdict appears one call later, when the history begins with the new block and the retained turns are sent behind it. The test therefore needs to inspect the first request after the swap. The Claude API's compaction response, from the beta enabled by `compact-2026-09-04`, does not report on kept thinking.